**Q: I keep pasting the same standing instructions into prompt after prompt with Claude. Is there a better home for them?**

There is. Anthropic's guide "Best practices for prompt engineering for 2026," dated November 10, 2025, distinguishes instructions for a particular prompt from instructions you want applied to every session. For the second kind, it recommends moving them into CLAUDE.md files, skills or other steering methods.

The guide raises this alongside the shift toward context engineering, and it adds that the shift doesn't diminish the importance of prompt engineering. Individual prompts remain part of the larger context that shapes the AI's behavior.